**`reply target is a symlink` and `cannot vet reply target`**

These phrases follow `Refusing to send:` when Claude Code declines to deliver a message to another of your sessions on the machine. `reply target is a symlink` means a symbolic link sits at the target's socket path, where it could redirect the message to an endpoint the target didn't create. `cannot vet reply target` means the path couldn't be inspected at all, for example because of a permission error. Should the symlink refusal recur for one session, investigate what created the link at the path listed under `Peer address` in that session's `/status`.